Midway through long family-history sessions, a genealogy app asks for longer storage of the conversation once the user opens an archive scan. That one request is always expensive.

Raising the prompt cache duration mid-conversation forces a full rewrite. The prompt cache keeps a repeated prompt prefix for 5 minutes or 1 hour. On October 21, 2026, Anthropic tested Claude Fable 5.1, Claude Opus 5.5, Claude Sonnet 5.5 and Claude Haiku 5.5 on the Messages API with no tools, adaptive thinking and `high` effort. In a conversation cached at 5 minutes, the first 1-hour request that added a turn read nothing and wrote the whole prompt at the 1-hour price, 55 times of 55. The following 1-hour request read everything.

A system prompt cached at 1 hour from the first request was still read. If long pauses are expected, choose 1 hour at the start.